**I'm new to the Zoom plugin for Claude. When my Cobrowse SDK integration throws an error code, does the plugin's troubleshooting page list what each code means?**

No. The partner-built Zoom plugin in the anthropics/knowledge-work-plugins repository has a skill called `cobrowse-sdk`, and its page `troubleshooting/error-codes.md` contains no table of codes. It gives Claude one instruction: "Use official API guidance and startup diagnostics to map error behavior." Claude is told to work out how the Cobrowse SDK's errors behave from those two inputs, the official API guidance and the startup diagnostics. For the details, the page points to two other places: an Error Codes Reference and the official API documentation.